A data engineer is writing a script to read a grading model's verdicts on lesson plans. He has two worries: how half-met requirements are counted, and whether stray prose will break his parser. The sample LLM-as-judge system prompt in the evals README of anthropics/k12-teacher-skills settles both.

On grading, pass means the criterion is clearly and fully met. Fail means it is absent, incomplete or only partially met, so a half-met requirement fails. On format, the prompt ends with this instruction:

```
Respond ONLY with a valid JSON array — no preamble, no markdown fences, no
trailing text. Each element: {"id": "...", "pass": true|false,
"explanation": "one sentence"}.
```

The judge is thus asked for an array in which each element carries an `id`, a boolean `pass` value and a one-sentence `explanation`.